A furniture retailer's Go delivery assistant needs tools from two places. A courier company hosts an MCP (Model Context Protocol) server on the internet, and the retailer has a small MCP executable of its own that the app starts on the same machine. Claude Platform has a different route for each.

The courier's server is remote and the Claude API can reach it, so the MCP Connector is the feature for that one. For the local executable, the application connects the session itself and lets the Anthropic Go SDK's `mcp` package convert the tools. That means running `go get github.com/anthropics/anthropic-sdk-go/v2/mcp`, calling `mcp.NewBetaTool(mcpTool, session)` for each tool in `session.Tools(ctx, nil)`, and passing the slice to the beta tool runner, the SDK's automatic tool use loop, via `client.Beta.Messages.NewToolRunner`. That session is kept open until the runner is done.